**Q: We've built agent infrastructure before and are considering Claude Managed Agents for an always-on agent. I'm assuming the event inbox and outbox come included. Is that right?**

No, those two are left to the developer. William Hu's guide "Building always-on agents" (November 13, 2026) divides the work this way for an always-on agent built with Claude Managed Agents. Built in are schedules, memory, permissions, and the session and run. A session is the transcript of messages and tool calls, and a run is one period of work inside it. Your team builds three parts: follow-up timers, the event inbox that holds events ready to start a run, and the outbox that holds outgoing messages until they are delivered. Timing is therefore split, with schedules built in and follow-up timers built by you.